`anthropicaws` is the import alias for `github.com/anthropics/anthropic-sdk-go/v2/aws`, the Anthropic Go SDK package for Claude Platform on AWS (available in beta). The alias avoids a name collision with `github.com/aws/aws-sdk-go-v2/aws` when a program imports both packages.

```go
import (
	anthropicaws "github.com/anthropics/anthropic-sdk-go/v2/aws"
	"github.com/aws/aws-sdk-go-v2/aws"
)
```